**Will records from the outage window show up once KMS is back?**

I figured Anthropic would hold on to new records while our key service was down and encrypt them later. This is a Claude Platform workspace with a customer-managed key.

**Answer:** That assumption is mistaken. Records that Anthropic can't encrypt while your key management service is unreachable aren't kept, so restoring access won't bring them back. Data stored before the outage is treated differently: it stays unchanged, though Anthropic can't decrypt what the key protects from the time the key stops working until the service is reachable again. A customer-managed key (CMEK) is the key you hold in AWS KMS, Google Cloud KMS, or Azure Key Vault. You get access through Enterprise Frontier Safeguards, which is in beta, or Enterprise Data Controls.